**Q: One of our work areas isn't a rectangle. How does the claude-for-manufacturing floor layout describe areas, and can it handle an odd shape?**

Areas are called zones, and they go on the required `Zones` header line. The floor layout contract in Anthropic's claude-for-manufacturing plugin writes each one as `Name (x,y,w,h)`, a name followed by its box, and separates zones with `;`. The first two zones of the contract's worked example look like this:

```
Cell A (0.03,0.06,0.44,0.40); Cell B (0.53,0.06,0.44,0.40)
```

An irregular zone can add optional outline points after its box:

```
Name (x,y,w,h) [x1,y1 x2,y2 ...]
```

When a zone has no outline points, its box is drawn.